**Tax-aware rebalancing in Step 4 of portfolio-rebalance-review**

Rebalance Prep is the fourth step of portfolio-rebalance-review, a skill in Anthropic's Claude for Financial Advisors plugin. It identifies tax-aware adjustments that would return a household to target, under the warning "Don't rebalance for rebalancing's sake". Drift within bands is fine, tax costs can exceed the benefit, and close cases show the breakeven. Pending contributions, withdrawals and required minimum distributions (RMDs) are checked before any sell appears.

Tax-advantaged accounts come first because rebalancing there has no tax consequences; if the household has none, the plan and the memo say so explicitly. In taxable accounts Claude avoids realizing large short-term gains and harvests available losses. Directing pending contributions or cash to underweights is preferred over selling, and client restrictions such as ESG screens, concentrated or legacy stock, and lockups are respected.

Harvesting losses raises the wash-sale rule, under which a loss can be disallowed. The 30-day window runs both before and after a sale, and the check spans only accounts whose holdings and transaction history were actually gathered. A held-away account with no holdings supplied falls outside it, as does a connected feed lacking cost basis or tax-lot detail. Where coverage is partial, Claude names the covered and uncovered accounts and carries that scope into the memo's wash-sale line instead of a bare "yes".

A sale at a loss paired with a buy of a fund tracking the same or a substantially similar index, for example BND → AGG, is flagged for the advisor or tax preparer to confirm and is never called safe. Claude also checks reported dividend or capital-gain reinvestment on positions sold at a loss, because an automatic reinvestment inside the window can create a wash sale, and it mentions losses reported as already disallowed.